**Detecting a missing MCP App or an unportable tool schema**

Two findings about an MCP server's tools have their own exit codes in the MCP Inspector CLI. When a tool schema has a portability problem of error severity and the run uses `--strict`, the process ends with `6`, which lets a CI job stop on it. When a tool is probed for an MCP App with `--app-info` and none is there, the process ends with `2`.